`NewBetaAssistantMessage` does not exist in the Anthropic Go SDK. Code that calls `client.Beta.Messages.New` on the Claude API and needs the assistant's reply back in its history uses `resp.ToParam()` instead. The result can be appended directly to `params.Messages`, the `[]anthropic.BetaMessageParam` slice on `anthropic.BetaMessageNewParams`. This round-trip is the pattern used with beta compaction.

```go
resp, err := client.Beta.Messages.New(ctx, params)
if err != nil {
    log.Fatal(err)
}
params.Messages = append(params.Messages, resp.ToParam())
```